`/performance-review` is a command in Adspirer Search Ads, the Claude plugin made by Adspirer. It produces a scorecard for the user's Google Ads and Microsoft Advertising campaigns, compared with the previous period, and lists the top problems and next actions. The scorecard is read-only.